**`ToolsetToolUseBlock` (Claude Messages API)**

`ToolsetToolUseBlock` is a union type in the Claude Messages API with three members: `BrowserToolUseBlock`, `ComputerToolUseBlock` and the generic `ToolUseBlock`. The browser member is a union in its own right, made of 31 variants. Among them are `BrowserNavigateToolUseBlock`, `BrowserListTabsToolUseBlock` and `BrowserNewTabToolUseBlock`.

```
ToolsetToolUseBlock = BrowserToolUseBlock or ComputerToolUseBlock or ToolUseBlock
```